The Zoho CRM connector's listing in the Claude marketplace claims three benefits for people who use Zoho CRM through Claude. Users spend less time on manual searching, data entry, and repetitive edits, it says. The listing also says data is kept accurate and consistent at scale, and that the CRM can be set up and administered faster, without switching between tools.